"Set up and govern Cowork" is a Claude Academy page that collects everything an organization's rollout team needs to set up, govern, and roll out Claude Cowork. It offers a setup checklist for planning the rollout, four resources for training a team, and a reference list of Help Center articles and guides on topics such as deployment, access controls, monitoring, security architecture, and customer experiences.